`deployment_run.*` webhook events in Claude Managed Agents (beta header `managed-agents-2026-04-01`) report that a scheduled run of a deployment started, succeeded or failed. A scheduled deployment is an agent that fires on a cron schedule, and each such event carries the run ID as `data.deployment_run_id`. A sibling family, `deployment.*`, reports on the deployment itself: created, updated, paused, unpaused, archived or deleted. Together they let an application react without polling. Manual runs, started through `POST /v1/deployments/{deployment_id}/run`, emit no `deployment_run.*` event.